**Cache-friendly request design for the Claude API**

Cache-friendly design means structuring Claude API requests so that prompt caching, which stores large context to reduce costs, keeps working from call to call. It involves three practices: a frozen system prompt, a deterministic tool order, and deliberate placement of volatile content (anything that changes between requests). All three follow from the prefix-match rule, under which a changed byte in the prefix invalidates whatever comes after it.